**Editing and checking an external key config in the Claude API**

Changing only some fields of an external key config does not require resending the rest, because the Claude API leaves any omitted field as it was. That partial edit is the Update External Key operation:

```
POST /v1/organizations/external_keys/{external_key_id}
```

Checking a config against the customer's KMS (key management service) is a separate request among the Organization endpoints. It adds `/validate` to the same path and is named Validate External Key:

```
POST /v1/organizations/external_keys/{external_key_id}/validate
```